An agent that runs for hours usually needs two things built for it, by Anthropic's account: an environment in which to run, and some way of saving its progress. One AWS-operated service provides both the environment and the progress saving. That service is Claude Managed Agents for Amazon Bedrock, which Anthropic announced in public preview at AWS re:Invent.